**Why an AI's answers come out generic, and the remedy**

Generic answers usually appear when an AI lacks context about the asker's work, according to a Claude Academy course for life scientists. The remedy it teaches is to give Claude your research, your methods and your goals, and to set that context up so it carries over from one session to the next. AI Fluency for Scientists (beta) covers this under the heading "Give AI the context and goals it needs."